**Q: I already have a solid outline. Am I right that the flashcards skill in the claude-for-legal law-student plugin is meant for a different job than outlining?**

Yes. The skill draws that line itself: "Outlines are for synthesis; flashcards are for memorization." Its stated reasoning is that the bar exam and most law school exams reward fast rule recall, which is what cards train.

Your outline is useful to it as raw material. The flashcards skill generates cards from a student's outline, notes or casebook excerpts. It then drills those cards with light spacing and keeps track of what has stuck and what hasn't. The plugin lives in Anthropic's GitHub repository anthropics/claude-for-legal.